When can we launch our copy of this branded tablet, and what exactly are we copying? A portfolio analyst at a generics manufacturer brings that question to the clinical-trial-protocol skill from Anthropic's anthropics/healthcare GitHub repository.

For a generic, the skill runs its ANDA (Abbreviated New Drug Application) research track. It directs Claude to find the Reference Listed Drug (RLD), the approved product whose data the generic relies on, in the FDA's Orange Book. From that entry Claude extracts the NDA number and drug name, the active ingredients with their strength, and the dosage form and route (for example tablet, oral). It also pulls patent numbers and their expiration dates, the exclusivity expiration, which the skill describes as the date when a generic can be approved, and the TE code, the therapeutic equivalence rating. The skill does not replace legal review.